When each Slack mention of Claude and each direct message comes back with a reply saying Claude Tag has been turned off for the organization, a switch is off. On an Enterprise plan, an Owner can fix this at the top of the Claude Tag admin page, and launching Claude Tag also turns the switch on. Its name is `Enable Claude Tag`, or `Enable Claude Tag for your organization` on the earlier admin page.